**Field guide to a `session.usage` payload**

A `session.usage` event from Claude Managed Agents (beta) reports cumulative figures for the whole session. It contains:

* the session's token totals
* `list_cost`, the tracked cost at public list rates
* `active_seconds`, the running time
* `server_tool_use`, with the request counts `web_search_requests` and `web_fetch_requests`
* `budget`, included only if the session has one

Java and PHP use camel-case names such as `listCost` and `serverToolUse`, while C# and Go use `ListCost` and `ServerToolUse`.